Anthropic's AI Fluency Index, published in February 2026, found that users told Claude how they wanted it to interact with them in only 30% of the Claude.ai conversations studied. The report called this habit "setting the terms of the collaboration" and listed it among the areas where many users could improve. It advised establishing these expectations up front, because doing so can change the dynamic of the rest of the conversation.